Team lead Elena is deciding whether Claude can cover her daily planning, her clients' home alerts and the lead pools her agents share. She asks for the actual tool names.

The BoldTrail plugin in the Claude marketplace lists them. It includes `createTask`, `completeTask`, `getTasks`, `getAppointments` and `coach`. For property search alerts, the listed tools are `createSearchAlert`, `getSearchAlerts`, `deleteSearchAlert` and `goToSearchAlertsPage`. For ponds, which are BoldTrail's shared lead pools, and for offices, they are `createPond`, `listPonds`, `getPondContacts`, `getNonPondContacts`, `listOffices` and `getOfficeMembers`.

Elena needs a BoldTrail account to use them. The plugin only recognizes the contacts, offices and records associated with her account and role, and property listing search is not available even though search alerts are covered.